Connecting a folder is what lets Claude read and write the files in it during a Claude Cowork task, and unconnected folders stay out of reach. Since the actions Claude takes for you are real, look over its plan before you allow it to continue, particularly with sensitive files. On the network side, your configured egress settings govern access, though web fetch, web search and MCPs such as Claude in Chrome fall outside them. Cowork groups these two limits under the name controlled file and network access.